`/v1/environments` serves the Environment, one of the four core concepts in Claude Managed Agents. An Environment is a template: it defines the configuration used when containers are provisioned. It is distinct from the Container, which is the isolated compute instance where an agent's tools run bash, file operations and code. A session references an environment alongside the ID of a pre-created agent and its initial instructions.